# How to get a working development copy of the `ant` CLI

`ant` is the official command-line tool for the Claude Platform, and its code is kept in the GitHub repository anthropics/anthropic-cli. These steps follow the repository's CONTRIBUTING.md and take a new contributor from setup to a usable binary.

**1. Prepare the environment.** Run the two setup scripts in this order:

```sh
$ ./scripts/bootstrap
$ ./scripts/lint
```

Together they install all the required dependencies and build the CLI.

**2. Try a command from your working copy.** The `scripts/run` script builds the CLI from source and then runs it. This example passes it the `messages create` command with the `--help` flag:

```sh
$ ./scripts/run messages create --help
```

**3. Produce a binary if you want one.** When a standalone executable suits you better, use the build script. It places a binary named `ant` in the root of the repository.

```sh
$ ./scripts/build
```

**4. Format your changes.** The project relies on gofmt, the standard code formatter, and wraps it in a script:

```sh
$ ./scripts/format
```

**5. Know the license terms.** Contributing to anthropics/anthropic-cli means agreeing that your contributions are licensed under the Apache License, Version 2.0. The contributing guide points to the repository's LICENSE file for the text.